Genspark is an AI workspace made for non-technical knowledge workers. From a single prompt, it produces slides, spreadsheets, documents, design posters or websites. At the center of the product is the Super Agent, which relies on Anthropic's Claude to coordinate more than 150 specialized tools in response to whatever the user has asked for. Anthropic describes the company and this design in its Genspark customer story.